**Keeping an unattended review agent from prompting or running unbounded**

A job launched by a scheduler has nobody to answer a permission prompt and nobody to stop a run that goes on too long. The read-only agent in the Claude Cookbook scheduled repository reviewer handles both problems through Python Claude Agent SDK options. Prompts are removed, and calls lacking pre-approval are denied, by the `dontAsk` permission mode. Turn count and cost are bounded by `max_turns` and `max_budget_usd`, shown here with placeholder values:

```python
ClaudeAgentOptions(permission_mode="dontAsk", max_turns=..., max_budget_usd=...)
```